**Pre-flight checklist: a Claude batch with very long outputs (Java SDK)**

Run through these checks before submitting a Message Batch, an asynchronous group of Claude Messages API requests, in which some requests ask for unusually large `max_tokens` values. A ceiling of 300,000 tokens is available to batches as a beta feature.

**Check 1: Which model does each request name?** Look at every `.model(...)` call. If a request uses Claude Opus 5.6 (`claude-opus-5-6`) or Claude Sonnet 5.6, stop here, because those two models do not support the long-output beta. The 300,000 cap holds only for models that support it.

**Check 2: Is the beta name typed exactly?** The string is `output-300k-2026-03-24`, including the date at the end.

**Check 3: Which builder receives the name?** It must be the outer `BatchCreateParams` builder, which holds the requests. A `BatchCreateParams.Request.Params` builder describes one request and is not where betas are set. In this fragment, `request` is an already built `BatchCreateParams.Request`:

```java
BatchCreateParams params = BatchCreateParams.builder()
    .addBeta("output-300k-2026-03-24")
    .addRequest(request)
    .build();
```

**Check 4: Which client path submits the batch?** Any batch that relies on a beta feature, this one included, goes through `client.beta().messages().batches()`. A call chain that reads `client.messages().batches()` is the non-beta route and needs to change.

**Check 5: Do the general batch limits still hold?** A batch accepts up to 100,000 requests or 256 MB. Its requests cannot set `stream`, `speed`, `fallbacks` or `max_tokens: 0`, even where the Java builder offers the method.